`properties` and `required` are the two keys that describe parameters inside a Claude tool's `input_schema`, whose own `type` is `"object"`. Each entry under `properties` is one parameter, keyed by its name and given its own `type` and `description`. The `required` array lists the names of the parameters that are mandatory. In a Messages API tool definition for a weather lookup:

```json
"input_schema": {
  "type": "object",
  "properties": {
    "location": {"type": "string", "description": "City name"}
  },
  "required": ["location"]
}
```